**`ant apply` and model updates**

`ant apply` is a CLI command that manages a Claude Managed Agents (beta) agent from a file. For an agent managed this way, a move to a new Claude model is made by putting the new `model` object, with its ID and chosen settings such as `effort` or `inference_geo`, in the agent's file. Updating the agent by any other route makes the next `ant apply` refuse to run.